**Q: I assumed the validating agent in Claude Security reads Claude's trace and checks it line by line. Is that how it works?**

It never sees the trace. In Stage 1 (Default Attack Surface Reduction) of the Claude Security plugin's attack-surface-analysis skill, every proven candidate and every gate's zero-behavior-change claim goes to a clean agent for adversarial validation. That agent receives the claim and its coordinates, never Claude's trace, notes or reasoning. For a gate's claim it also gets the gate patch and `regression.patch` (the regression suite), because the claim cannot be checked without them; a claim about every gate comes with every gate's patch. Claude finishes `regression.patch` before sending a gate's claim, and if it changes afterwards, the report says what changed.